On Claude Platform, Anthropic Human Review names the process that follows automated safety monitoring. The monitoring checks prompts and responses, and a small, specialized team of approved reviewers at Anthropic can then review what it found. A new workspace that uses Anthropic-managed storage has Anthropic Human Review on by default, without anyone enabling it.